# How to deliver model and effort defaults to Claude Desktop on 3P devices

These steps set the models and effort levels for Claude Desktop on third-party (3P) and then put the values in the form that each delivery method needs.

1. **List the models.** Add entries to `inferenceModels`, using the exact IDs that your provider expects. Put the default model first.
2. **Cap effort.** Write an entry as an object and add `maxEffort` to it.
3. **Choose the starting level.** Set `defaultModelEffort` at the top level. It controls the effort at which the default model starts.
4. **Apply the defaults to all new work.** Set `alwaysStartWithDefaultModel` to `true`.

For a deployment that offers Claude Sonnet 5 and Claude Opus 5, holds both to high effort at most, and opens each new conversation and session on Claude Sonnet 5 at medium effort, the result is:

```json
{
  "inferenceModels": [
    { "name": "claude-sonnet-5", "maxEffort": "high" },
    { "name": "claude-opus-5", "maxEffort": "high" }
  ],
  "defaultModelEffort": "medium",
  "alwaysStartWithDefaultModel": true
}
```

5. **Match the format to the delivery method.**

| Delivery method | Form of the values |
|---|---|
| Bootstrap server response | Plain JSON, as shown |
| Linux managed file | Plain JSON, as shown |
| macOS profile | The same values, encoded as described under Value types in the Claude Desktop documentation |
| Windows registry | The same values, encoded as described under Value types |

6. **Check the outcome.** Start a new task on a configured device. Claude Sonnet 5 should be selected at medium effort.